**Our MCP server returns its tool list in pages. Is grabbing the first one fine?**

No. If a server paginates its tools and you're wrapping it as custom tools for Claude Managed Agents (beta), declare the tools from every page on the agent. The listing happens in two places: once in the code that declares tools on the agent, and again in the self-hosted sandbox worker, which lists the MCP (Model Context Protocol) server's tools at startup. The worker has to cover the same pages as the declaration.

A mismatch matters because the worker answers only tools registered with it. When a declared tool has no worker or client serving it, a call leaves the session paused with a `requires_action` stop reason until a result is posted.